**Q: The engineer who deployed our Claude Enterprise MCP tunnel left last week. Her tunnel tokens stopped working when she left, didn't they?**

They didn't. A tunnel token stays valid after the person who created or deployed it leaves, so you need to act on both kinds:

1. Replace any connect token she handled. That's the token `tunnel-client`, the tunnel client, uses to connect out to Anthropic.
2. Have an Owner (a member with the Owner or Primary Owner role) revoke a setup token she handled. That's the token the `setup` component uses to add a certificate authority (CA) to the tunnel.
3. After the revocation, check the tunnel's CAs, which Anthropic uses to verify the proxy's certificate.

Apply the same steps when the person leaving created the tokens and didn't deploy them.